`workflows.enabled` is the setting on a self-hosted Claude Managed Agents server that decides whether agents can start dynamic workflow runs. Its environment variable is `CMA_WORKFLOWS__ENABLED`, and its default is `true`, so workflow runs are allowed on a server where nobody has changed it. The value `false` does more than block new runs: any agent that has workflows can no longer start a session at all. An operator should account for those agents before making the change.